A developer writing a parser for quoting records wants to show reviewers exactly what was in the CAD file before and after a design step, and needs to know which values might be missing.

The geometry estimate contract in the claude-for-manufacturing plugin (anthropics/claude-plugins-official) keeps this evidence in `document_integrity`, the object that records whether the Fusion document picked up unrequested geometry. `bodies_before` and `bodies_after` list names as Fusion listed them, `sketches_before` and `sketches_after` do the same job for sketches, and `checked_at` is a timestamp with zone. All five are marked Degrades and may be null, so her parser has to accept null for each. The contract's worked example fills them in this way:

```yaml
document_integrity:
  result: clean
  bodies_before: []
  bodies_after: ["Bracket_Upper"]
  sketches_before: []
  sketches_after: ["Profile_Top", "Bore_Sketch"]
  checked_at: 2026-10-13T10:44:00-04:00
  detail: null
```